To keep the first install's files from being overwritten while you change the certificate option of a Claude Enterprise MCP tunnel, do the work for the replacement install in a new directory. The replacement also needs a name that differs from the running install's. Choose another install name for this second install, and put it in every step and command that concerns that install.